**Capping or ending spend on a linked app**

A customer whose Claude organization pays for usage in a developer's app can limit that spending with a spend cap or unlink the app, and both actions happen in the Claude Console. The arrangement has a condition: the customer's organization must be one that pays Anthropic directly for its API usage. These controls are part of Linked billing, a Claude Platform feature launched in beta on November 17, 2026.